**What hedged requests add to the bill**

Hedged requests to the Claude API are paid for per late task. Any task still running at the deadline triggers a second attempt and incurs its cost, while tasks that finish before the deadline add nothing. Cancelling the slower of the two attempts reduces the charge. Total extra spend rises with the share of tasks that reach the deadline.